Is a sequence of several tool calls evidence that Claude reasoned between them? It is not. A model such as Claude Sonnet 5.6 can fetch one record, receive it, and fetch another whether or not any thinking occurs in the gap. The distinguishing sign is the position of the thinking: only at the opening of the turn, or also after tool results. Moving thinking into those later positions is what Claude Platform's interleaved thinking does.